**Our GitHub branch rule requires one approval. Could Claude's review satisfy it, and how do we prevent that?**

It could. When a GitHub branch rule requires one approval, the approving review that Claude Approvals posts can be that approval, so a pull request can merge without human review.

To stop Approvals from posting the review, add a `claude: comments` rule, which means Claude doesn't approve, to your root policy file. The rule must have no condition, be written for every path, and have `nested: inherit` set on it, and the policy file must be enforced. One exception remains: a parent policy file can bypass that rule with `nested: bypass`. Claude Approvals is in public beta on Team and Enterprise plans.